When Claude sends a bad argument to a tool in an MCP App and could succeed on a second try, the correction should travel in an ordinary result, such as the text "Nothing was added. Call add_item with the item's name as a string." Error results are a poor carrier for such advice, because the message written by the developer might not be in what Claude receives. To mark a call to an app tool (one registered in the app's view) as failed, either throw an error or return `isError: true`.